**An administrator's session should not receive administrator rights**

Suppose the person who started a Claude Code session has administrative powers in other parts of your systems. Those powers should stay out of the credentials your service hands to the session. What belongs in them is read and write access to the resources required for coding work, sized for one session. This is the capability limit for internal credentials issued in exchange for `CLAUDE_CODE_SESSION_ACCESS_TOKEN`, the session JWT in self-hosted environments (public beta, Team and Enterprise plans).